A site reliability engineer at a streaming company can make a playback error happen every time. The request passes through many services, though, and he doesn't know which one to examine.

Step 2, Isolate, of the `/debug` skill addresses this stage. The skill belongs to the Engineering plugin in Anthropic's knowledge-work-plugins GitHub repository and runs a session of four steps: reproduce, isolate, diagnose and fix. Isolate follows Reproduce and covers three tasks.

First, it narrows down the component, service or code path involved. Second, it checks recent changes, specifically deploys, config changes and dependencies; the skill's tips call these top suspects. Third, it reviews logs and error messages.

He can start the session by typing `/debug` with the error message, then share the playback logs and what changed recently so that the Isolate step has material to work with.